**Q: A colleague told me Anthropic's computer use demo reminds the model about the advisor roughly every 20 turns. True?**

True. The advisor tool (beta) lets the executor model, which runs the agent loop, consult a higher-intelligence model for guidance. In its May 13, 2026 guide for Opus 4.6, Sonnet 4.6, Haiku 4.5 and Opus 4.7, Anthropic notes that the executor easily forgets the advisor exists, especially after many turns without calling it. The suggested advisor reminder: on sessions longer than about 20 turns without an advisor call, append a brief note that the advisor is available for planning or course-correction moments. Anthropic's computer use reference implementation uses a 20-turn cadence and appends a one-line hint. The pattern is listed as experimental.